Kwame manages a fleet of engineering laptops and has spent an afternoon hunting for a policy setting that would relocate the Claude folders in each home directory. He hopes that turning on the migration to Claude Enterprise will separate them instead.

Neither route works. `~/.claude/`, `~/.claude.json`, and `~/Claude/` are shared between Claude Desktop on third-party (3P), which uses the organization's inference provider, and standard Claude Desktop, where users sign in to claude.ai. With the migration on, standard Claude Desktop also copies the migrated data, and these three locations are still shared. No configuration key moves them.

The boundary that does exist is the operating-system account. All three are in the user's home directory, so each OS user account has its own. Separately, a user can give 3P mode its own folder in place of `~/Claude/` under **Settings > Desktop app**, with **Change** next to **Storage folder**.